`skillScanningEnabled` is the Claude Desktop setting for skill scanning in third-party (3P) deployments. Version 18.19841.1 (2026-12-01) removed its Beta label and made skill scanning generally available. The release did not switch the feature on: skill scanning stays off until an administrator turns it on.